**Where and when things happen at run time: a comparison**

The AGENTS.md of Anthropic's "Ship Your First Managed Agent" workshop lists several run-time facts for the coding agent that builds on Claude Managed Agents. They can be compared by place and by timing.

| Item | Place or timing |
|---|---|
| Dashboard | Started with `streamlit run app.py`; its chat panel shows which of the four parts are on |
| Log | Mounted in the agent's container at `/mnt/session/uploads/app.log` |
| Custom tools | Run on the local machine in `handle_tool()` |
| Memory stores | Attach when a session is created, not afterwards |
| Output files | Written under `/mnt/session/outputs/`, listed a few seconds after the turn ends |

The two container paths serve different purposes. The uploads path is where the log is mounted, while the outputs path is where the agent writes files. Those written files are found with the call below, and AGENTS.md says they appear a few seconds after the turn ends:

```python
files.list(scope_id=session_id)
```

Custom tools differ from both because they execute on the local machine. In the multiagent setup, a sub-agent can call one too. Its call arrives on the session stream with `session_thread_id` set, and the code answers it like any other custom tool call.

Timing separates memory stores from output files. A memory store attaches at the very start, at session creation, whereas an output file shows up in the listing only after a turn has finished.